**Early traction compared with product-market fit**

Anthropic's "The Founder's Playbook: Building an AI-Native Startup" separates two things that can look alike after a minimum viable product (MVP) ships: early traction and product-market fit. The distinction follows from how the guide defines the MVP stage. It treats the stage as an exercise in gathering evidence rather than a construction phase, with the evidence now concerning the solution instead of the problem space.

| | Early traction | Product-market fit |
|---|---|---|
| Who produces it | Ephemeral forces such as the founder's friends, prospective buyers at an investor's other portfolio companies, or a Hacker News headline | A specific, identifiable group of users |
| What it looks like | Launch energy, such as a spike | Retention, revenue or referral |
| What it establishes | It does not reliably predict week six or week twelve, after the initial boost fades | Genuine evidence of it is the exit condition of the MVP stage |

The three signals in the right-hand column each name a user behavior. Retention means users found the product valuable enough to return to it, revenue means they paid for it, and referral means they told others about it. These match the question the guide poses for the whole stage, which is whether a real, identifiable group of people finds the solution valuable enough to use it, return to it, pay for it and/or tell others about it.

The guide notes that agentic coding tools can bring a founder to the moment of shipping faster than ever before, and that shipping feels like confirmation of having been right all along. Its warning is that impressive early numbers are no guarantee that the market needs the product.